A concert ticketing company has one admin tool written in Go and an older one in Java, and both decide which code Claude may edit or merely read. An error message mentions `read_only_repositories`, yet searching either codebase for that spelling finds nothing.

The spelling depends on the SDK language. In the Claude Tag API, a beta offered only to Claude Enterprise organizations, a Bundle has a write access list and a read-only list of repositories:

| API name | C# and Go | Java and PHP |
|---|---|---|
| `repositories` (write access) | `Repositories` | `repositories` |
| `read_only_repositories` | `ReadOnlyRepositories` | `readOnlyRepositories` |

So when a `repository_read_only` or `repository_writable` error asks for both lists, the Go tool supplies `Repositories` and `ReadOnlyRepositories`, while the Java tool uses `readOnlyRepositories` for the read-only list. A C# port would follow the Go names, and a PHP port the Java one.